`max_iterations`, the iteration limit on the Claude SDK tool runner (beta), also counts automatic resumes of paused turns. In Python `anthropic` 1.1.0 and later and TypeScript `@anthropic-ai/sdk` 0.121.0 and later, the runner sends a new request whenever a response has `stop_reason: "pause_turn"`, meaning the Claude API's server-side tool loop reached its own iteration limit. Each of those resumes uses one iteration. Earlier releases of the two SDKs do not resume at all.